# Troubleshooting: a dream is missing from `GET /v1/dreams`

**Symptom.** A call to List Dreams, the Claude API's beta endpoint for listing the dreams in a workspace, succeeds, but a dream you expected is absent from the results.

**Check whether it was archived.** The boolean query parameter `include_archived` defaults to `false`, and archived dreams stay out of the list in that case. Add `include_archived=true` and call again.

**Check whether you read only one page.** A request with no `limit` returns up to 20 dreams, and the highest value allowed is 100 (the lowest is 1). Look at `next_page` in the response. A string there is a cursor to more results: send it as the `page` query parameter. You have reached the final page only when `next_page` is `null`. A request that omits `page` always returns the first page, so repeating it will not move you forward.

**Check the time bounds.** `created_at[gt]` keeps dreams created after the given time, and `created_at[lt]` keeps those created before it. Each takes an RFC 3339 date-time and each is exclusive. With `created_at[gt]=2019-12-27T18:11:19.117Z`, a dream created at exactly that moment is filtered out. Move the bound slightly earlier to include it.

**Check the status filter.** When `statuses[]` is present, the list contains only dreams whose status matches one of the `BetaDreamStatus` values you supplied. A request with `statuses[]=pending` hides any dream in another status. To accept several statuses, repeat `statuses[]` once for each value. To see dreams of every status, drop the parameter.